`ANTHROPIC_WORKSPACE_ID` is read automatically by the Claude Platform `ant` CLI and names the workspace in which a command runs. It matters when the API key in use is a personal or service account key scoped to the organization, because such a key needs the workspace specified. The `--workspace-id` flag is the other way to supply it. Either form accepts only a `wrkspc_...` ID.

```bash
export ANTHROPIC_WORKSPACE_ID=wrkspc_01...
```